**Can I stop a Claude Managed Agents agent from spinning up its own threads?**

Yes. In the Claude Managed Agents beta Agents API, the multiagent subagents setting decides whether an agent can spawn session threads. Its request type is `BetaManagedAgentsMultiagentSubagentsParams`, and it has two forms, told apart by `type`. With `type: "enabled"`, the agent can spawn session threads. With `type: "disabled"`, it cannot, which is the form you want:

```json
{"type": "disabled"}
```

The disabled form has no field other than `type`. The enabled form also accepts two optional fields, `inline_agents` and `predefined_agents`, which govern what kinds of agent the spawned threads can run.